An engineering manager, Tomás, wants his team to notice when a long Claude Code session is getting expensive. A teammate has started printing a spending number at the bottom of the terminal, and Tomás asks what currency it is in and whether it is exact.

The number comes from the Claude Code status line, a bar that runs a script and passes it JSON session data on stdin. The field `cost.total_cost_usd` is the session's cost in US dollars, and it is an estimate, so Tomás should read it as an approximate figure and not an exact one.

Because the unit is already dollars, a script only has to format it. In Python:

```python
import json, sys

data = json.load(sys.stdin)
cost = data.get('cost', {}).get('total_cost_usd', 0) or 0
print(f"${cost:.2f}")
```

A value of `1.5` appears as `$1.50`.